Three charges follow when a cheaper Claude model gets a task wrong: the tokens of the failed attempt, the retry, and any downstream cost of the failure. Those failed tasks, not the easy ones, set what the cheaper model really costs. Running the frontier model on everything would mean frontier rates for every task. Claude Platform's multimodel strategies exist for this gap, spending frontier intelligence only on the hard tasks in the tail.